**Security posture endpoint (Compliance API)**

`GET /v1/compliance/organizations/{organization_id}/security_posture` is a Claude Compliance API endpoint that returns an organization's security controls along with their current results. The controls are evaluated at the time of the request. A control comes with its attestation when the endpoint returns one for it. The single path parameter, `organization_id`, takes the organization's UUID. In the response, the `type` field is always `security_posture`.